SignWell, a Model Context Protocol (MCP) server listed as a plugin in the Claude marketplace, has two file tools alongside its document and template tools. The listing names them as follows:

```
file_store
file_validate_text_tags
```

They are the last two entries in the server's list of 14 tools for SignWell's e-signature workflows, and the only ones that use the `file_` prefix.